Claude can work with local connectors by way of a desktop extension, and one scientific integration is built on that ability. Someone who wants its 600+ vetted research tools in Claude gets them through the Claude Desktop App, where the integration is distributed in desktop extension form. Its name is ToolUniverse.